**Exact label and location of the control that disables the Security posture page**

*Runbook step needed: what do I click in claude.ai, and what should the warning box say?*

Open the Security posture page, which is headed **Security Center**. At the end of the header row is an actions menu, and the item you want is **Turn off Security Center**. An **Owner**, a **Primary owner**, or a member whose custom role has **Owner access** can turn the page off.

Your warning box should list two effects that last while the page is off:

1. The Compliance API's Security posture endpoint returns 404 for your organization.
2. Every member who can see the page gets no results, and the page shows them **Security Center is off**.